A Claude Code plugin can add always-on tokens to every session, and `claude plugin details <name>` reports that figure under `Projected token cost`. For a breakdown by individual skill, agent, and command, with both an always-on estimate and an on-invoke estimate for each one, read the section titled `Per-component (rounded)`. If that breakdown is missing, the plugin has none of those components, because Claude Code leaves the section out in that case.